**Role session name in Claude Tag AWS sign-ins**

The role session name on a Claude Tag sign-in to an IAM role is an opaque ID for the Claude session that signed in. One sign-in's temporary credentials last 1 hour, and Claude may reuse them for most of that hour across threads in the same channel. Many requests therefore create no sign-in event in CloudTrail. When AWS keeps responding with 403, a new sign-in follows within about five minutes.